**`prod-deploy-pipeline` as a model for rule names**

The value `prod-deploy-pipeline` contains only lowercase letters and hyphens, so it fits the slug format that Claude API federation rules use, which permits lowercase letters, digits and hyphens. It appears in the example response of Update Federation Rule (`POST /v1/organizations/federation_rules/{federation_rule_id}`) as the `name` field of the `FederationRule` object. Renaming a rule to a slug already used in the organization fails with 409. On well-known shared issuers such as GitHub Actions, even a rename must supply a conforming `match` if the stored one does not yet constrain tenant identity.